**The Claude Tag version setting**

**Claude Tag version** is a setting on the **Advanced** tab of a Slack workspace's or channel's page in Claude Tag admin settings. It can't be used while Claude Tag is off for that workspace or channel. Its values include **New** and **Inherit**, and a switch between those two can be reversed later. On the Team plan, a single switch on the **Slack** page normally replaces this setting.